**Contributing rules in the Browser Use Demo test README**

The test README of the Browser Use Demo, in Anthropic's claude-quickstarts repository, makes five requests of contributors who add new features or refactor. They should add corresponding tests for new functionality, ensure that all edge cases are covered, run the full test suite before committing, maintain more than 95% code coverage, and update the README if the test structure changes.